A florist network's ordering coordinator edits her blocked message in Claude Desktop, removes the offending sentence, and is blocked again. She asks the developer who built the company's screening service what went wrong.

The service is the AI security server for Inference hooks, the Claude Enterprise feature that allows or denies governed prompts before inference. Editing was the right move. In claude.ai, including Claude Desktop and the mobile apps, the user edits the denied message or an earlier one. Sending a corrected copy as a new message doesn't help, since every request carries the whole conversation, denied message included.

Her attached price sheet was the remaining cause. On the web and in Claude Desktop, an edit resends the message's attachments unless the user removes them. She can edit again and drop the sheet, or open a new chat.